**Are response fields pointers in the Anthropic Go SDK?**

*I'm used to Go API clients where every optional field is a `*string` and I nil-check everything. Do I need that for responses from `github.com/anthropics/anthropic-sdk-go/v2`?*

No nil checks of that kind are needed. The Anthropic Go SDK declares every response struct field as a plain value type, with no pointer or wrapper around it. Information about each property lives in a separate field named `JSON`, whose members are `respjson.Field` values. This illustrative struct shows the layout:

```go
type Animal struct {
	Name   string `json:"name" api:"nullable"`
	Owners int    `json:"owners"`
	Age    int    `json:"age"`
	JSON   struct {
		Name        respjson.Field
		Owners      respjson.Field
		Age         respjson.Field
		ExtraFields map[string]respjson.Field
	} `json:"-"`
}
```

Even the nullable `Name` is an ordinary `string`. You read the value from `res.Name` and its metadata from `res.JSON.Name`.